**Q: I saw a model called Claude Mythos 5.1 mentioned next to Fable 5.1. It's for Project Glasswing people rather than everyone, right?**

A: That's right. According to Anthropic's changelog, Claude Mythos 5.1 shipped alongside Claude Fable 5.1, and its stated audience is Project Glasswing participants. The two models appeared in a single announcement and share their headline specifications: a 1M token context window by default, 128K max output tokens, always-on adaptive thinking, and a price of $10 / $50 per million tokens.

The platform list in that announcement names only Fable 5.1, which is on the Claude API, Amazon Bedrock, Google Cloud, and Microsoft Foundry. Mythos 5.1 is described by who it is for, namely participants in Project Glasswing.